A .NET shop building a bug-triage product wants to define Claude agents and run sessions with them on Claude Platform. The lead developer assumes that C# isn't covered and has started writing raw HTTP wrappers, while also considering a small side service in another language.

Neither workaround is necessary. The official Anthropic C# SDK supports Managed Agents, which is a beta feature. On an `AnthropicClient` named `client`, the entry points are:

- `client.Beta.Agents` for agents
- `client.Beta.Sessions` for sessions
- `client.Beta.Environments` for environments

Related namespaces are part of the same support. All three listed paths sit under `client.Beta`, which is where the developer should look when searching the client for them. The bug-triage product can drop its wrappers and work with Managed Agents from its existing C# codebase.